**Q: My habit is to handle free-text survey answers much as I would short interview notes. Is that also the approach in Anthropic's synthesize-research skill?**

It is. The synthesize-research skill, from Anthropic's product-management plugin, says to treat open-ended responses "like mini interview notes." In practice that means coding each response with themes (tagging it with the themes that it touches), counting how frequently the themes occur across responses, and pulling representative quotes for each theme. The skill adds one more check. Look for themes that appear in the open-ended responses but not in the structured questions, because those are things the researcher did not think to ask about.